Claude Desktop on 3P is the way to run the Code tab of Claude Desktop on Amazon Bedrock, Google Cloud's Agent Platform, Microsoft Foundry, or a self-hosted LLM gateway. By default, Desktop connects to Anthropic's API, and the app can also be routed through a gateway. For comparison, the Claude Code CLI supports the third-party providers Amazon Bedrock, Google Cloud's Agent Platform, and Microsoft Foundry.